Share chats externally is an admin setting on Claude Team and Enterprise plans, and it is off by default. When it's on, members can invite anyone outside the organization to a chat by email. Each invited person signs in with the invited email address and sees a view-only snapshot of that chat. If an admin turns the setting off, people outside the organization lose access to shared chats, and turning it back on doesn't restore their access. HIPAA-ready organizations and those using customer-managed encryption keys can't use the setting.